With the linking finished, a developer at a construction estimating software company is ready to point employees' Claude scripts at the organization just created in the Verification Portal. She assumes that billing and region settings come along from the customer side.

A few steps remain for Enterprise Frontier Safeguards (EFS), in beta on Claude Platform. Once the internal organization, the one for staff use, is created or linked, and any copy of Legacy zero data retention (Legacy ZDR) has finished, EFS is set up in a new workspace inside it.

Because this organization was created in the portal, it can't send requests until it has its own credits or a contract. A company that also uses US-only inference has one more check: each workspace in the internal organization should show that setting before any request goes out.